**Does the date I created my Claude Platform on AWS workspace affect where Anthropic keeps my prompts and outputs?**

Yes, and the dividing line is September 18, 2026, 00:00 UTC. The general rule on Claude Platform on AWS is that Anthropic processes and stores your content, such as prompts and outputs, on AWS infrastructure. Workspaces created before that moment are the exception: for them, Anthropic might process and store the content outside AWS.

Suppose you have one workspace from August 2026 and another from October 2026. The October workspace follows the general rule, while content in the August one might be handled outside AWS. Anthropic's data use policies describe how content and metadata are processed and stored.